A project in Claude Cowork can be created from a working folder, the local folder Claude reads from and writes to. Doing so keeps the sources, instructions and memory attached. This suits tasks that come around repeatedly, such as a Voice of Customer synthesis that clusters customer feedback into themes every quarter.